"Fund your mission" is the set of skills in Anthropic's Claude for Nonprofits plugin that supports the full fundraising lifecycle. Claude researches donors, foundations, companies, and open grants with sources cited. Given a forwarded RFP (request for proposals), it breaks down eligibility, requirements, and what competing would take, and it can produce a requirements list and a first draft from the organization's own material. Grant reports include sources for their figures. Claude also prepares funder call briefs, write-ups, thank-you notes, donor updates, and stewardship plans for re-engaging donors.